# Reviewer Briefing: Questions About Deadlines, Accuracy and Links in an Earnings Update

These questions concern the earnings-analysis skill, part of the earnings-reviewer agent plugin in Anthropic's `anthropics/financial-services` GitHub repository.

**How much time does the workflow allow for writing and checking?**
Report Creation, Phase 4, covers Steps 13-14 and is budgeted at 2-3 hours. Quality Check & Delivery, Phase 5, covers Steps 15-16 and is budgeted at 30 minutes. These are the final two phases.

**What is the publication deadline?**
The timeliness checks ask for publication within 24-48 hours of the earnings release.

**Which data is acceptable?**
All of it must be from the latest quarter. The consensus estimates against which results are compared must be pre-earnings figures, not post-earnings ones.

**How exact must the numbers be?**
They must match the company's reported results exactly. The accuracy checks also cover the math behind estimates and valuation, typos in the ticker, company name or numbers, agreement between charts and their text descriptions, and a current date.

**Can a URL be pasted in as plain text?**
No. The skill requires clickable hyperlinks for all URLs, with no raw URLs displayed, and each link must be tested and working.

**Where do the links lead?**
SEC filings go to the EDGAR viewer. Earnings materials, namely the release, transcript and presentation, are all hyperlinked. Prior guidance leads to the prior quarter's materials.

**Who is responsible for the result?**
According to the repository's README, every output is staged for human sign-off, and the user is responsible for verifying it.